**`CLAUDE_CODE_DISABLE_GIT_INSTRUCTIONS`**

`CLAUDE_CODE_DISABLE_GIT_INSTRUCTIONS` is a Claude Code environment variable that, at `1`, removes two things from Claude's context: the built-in commit and PR workflow instructions, and the git status snapshot. It is useful when you rely on your own git workflow skills. When set, it takes precedence over the `includeGitInstructions` setting.

```bash
export CLAUDE_CODE_DISABLE_GIT_INSTRUCTIONS="1"
claude
```